**Q: One agent in my Claude Code workflow goes quiet for ages and keeps getting restarted. Can I give just that one more patience?**

Yes. The limit it's hitting is the stall window, the time Claude Code waits for an agent's output before ending the attempt. For a single agent, pass `stallMs` in milliseconds on its `agent()` call in the dynamic workflow's JavaScript script. This allows 30 minutes:

```javascript
agent(prompt, { stallMs: 1800000 })
```

If all your agents need more time, set `CLAUDE_ASYNC_AGENT_STALL_TIMEOUT_MS` instead. That setting reaches further than the workflow, since it also applies to subagents outside workflows.